**Glossary: five core terms of the Claude Tag API**

The Claude Tag API is a beta (header `experimental-claude-tag-2026-10-21`) open only to Claude Enterprise organizations. Its rules for Slack channels and workspaces rest on the terms below.

**Set up.** A Slack channel or workspace is set up when Claude Tag holds a settings record for it. Code isn't always involved. A person can set a channel up in claude.ai, and Claude's first use in a channel also sets it up, usually at the moment someone adds Claude to the channel in Slack.

**Ownership.** An organization owner connects a Slack workspace to the organization in claude.ai. For as long as that connection is active, the workspace and its channels belong to the organization. Making the connection sets the workspace up. For a Slack Enterprise Grid, the connection leads to as many as 200 of the Grid's workspaces being set up shortly afterward.

**`slch_` and `slws_` IDs.** These prefixes mark the API's own identifiers for a channel and a workspace, respectively. They differ from the IDs that Slack assigns, and a channel or workspace has one only after it is set up.

**Channel object.** This is the record that the API returns for a channel, with schema name `beta_claude_tag_slack_channel`. It carries IDs, settings and the sources of those settings, plus the times of setup and last change. Its `type` is `slack_channel`, and its `slack` field contains Slack's `workspace_id` and `channel_id`.

**Workspace object.** Its schema is `beta_claude_tag_slack_workspace`, and its fields match those of the channel object. Two values set it apart: `type` is `slack_workspace`, and `slack` has `workspace_id` alone.